**What `type` value do I put on an individual MCP tool in `configs`?** *Built-in toolset entries have one, so I assume these do as well.*

None at all. In Claude Managed Agents (beta), the `configs` array of an `mcp_toolset` configures tools exposed by a Model Context Protocol (MCP) server, and its entries differ from those of the built-in agent toolset: they take no `type` field. Only three fields are accepted, namely `name`, `enabled` and `permission_policy`. A valid entry looks like this:

```json
{ "name": "get_issue", "enabled": true }
```

One more built-in option doesn't carry over. The web settings available on the `web_search` and `web_fetch` tools do not apply to MCP tools.